The prefix check of preserved thinking on the Claude API is compatible with the normal flow of async tools. An async tool is a slow call answered immediately with `status: "running"`. Both that running result and the late result sent afterwards pass the check. Certain edits to the conversation can fail it, and what happens after a failure is not uniform: the outcome depends on the model.